Terraform users who need to read an Anthropic workspace along with its arguments that remain in beta can do so through the Anthropic Terraform provider (`anthropics/anthropic`), itself public beta software. The underlying workspace is identical to the one managed by `anthropic_workspace`; the difference lies in the beta arguments being included. The data source that exposes this view is named `anthropic_beta_workspace`.